Two services at a furniture manufacturer pick up agent sessions for a cut-list planner: one is written in Go, the other in TypeScript. Both teams want to know where the per-session credential shows up and how the process that runs the tools gets it.

For Claude Managed Agents self-hosted sandboxes (beta, header `managed-agents-2026-04-01`), the SDK pollers are `work.poller()` in Python, `new WorkPoller()` in TypeScript and `environments.NewWorkPoller()` in Go. Each work item they claim exposes the session's secret in its `secret` field, or `Secret` in Go. The worker authenticates with it, and there are two ways to supply it:

- Set `ANTHROPIC_WORK_SECRET` in the environment of the sandbox that serves that session.
- Pass it as an argument: `work_secret` to `handle_item()` in Python, `workSecret` to `handleItem()` in TypeScript, or `WorkSecret` to `HandleItem()` in Go.

Either way, the secret belongs to that one session and stays out of logs.